**This is my first time adding an app in PingOne. How do I create the entry for Claude, and which application type do I pick?**

Pick the SAML type. Creating the application connection is the first step of Claude single sign-on with PingOne, and it happens in the PingOne admin console:

1. Go to Connections → Applications → + Add Application.
2. Select "SAML Application."
3. Name it "Claude" and click "Configure."

These steps are the same for Claude Team plans, Enterprise plans, and Console organizations, and the setup requires PingOne Environment Admin access. The SAML configuration comes next and asks for the ACS URL and Entity ID, so have the WorkOS setup flow in Claude's Identity and access settings open already.